**What does math-olympiad do when it can't solve a problem?**

It is designed to say so. Anthropic's math-olympiad plugin for Claude Code, a competition math solver, lists calibrated abstention as part of its approach: it says "no confident solution" rather than bluff. Abstention here means declining to present an answer as solved when confidence is lacking. Someone who hands it a hard IMO or Putnam problem may therefore get that phrase back in place of a proof. The design fits the concern stated in the plugin's README, which is that self-verification gets fooled into accepting proofs.